**One task, two interfaces: how the screen decides a Claude latency metric**

Consider a travel-planning feature on the Claude API. For each request, Claude calls a flight-search tool, reads the result, calls a hotel-search tool and then writes an itinerary. Two measurements describe the wait. Time to first output (TTFT) ends when the first text or tool call appears. Time to last token (TTLT) continues until the task is complete, taking in every model call and every tool run along the way.

Which of them deserves the optimization effort depends on what the traveler sees.

In the first interface, the page shows a spinner and then displays the completed itinerary. This user is waiting for the finished result, and for such a chat or agent the whole task's time is the wait that usually matters. Reducing TTFT here changes little for anyone, because first-output timing has little meaning in an app until that app streams.

In the second interface, the reply streams into a chat window while the traveler watches. A streaming chat is usually judged by time to first visible output, and TTFT is at its most useful in this situation.

A second question remains after the metric is chosen: which requests should it describe, and against what goal? If the product owner has not complained about occasional very slow responses, named a deadline or set a target, the working assumption is the typical wait, meaning the median, with no target at all. That default is stated as an assumption, and the work proceeds on it.